**`[shell command execution disabled by policy]` in a Claude Code skill**

When this text appears where a skill's command output should be, Claude Code was configured not to execute the skill's injected shell commands. The block reaches skills and custom commands that come from a user, a project, a plugin, syncing or an additional directory, while managed skills and bundled skills keep running theirs. An administrator who wants the restriction to hold places it in managed settings, since users can't override it there. The responsible setting is `disableSkillShellExecution`:

```json
{
  "disableSkillShellExecution": true
}
```